Two `/claude-api` prompts support a move to Claude Haiku 5.5, and they differ in whether code gets changed. This one has Claude migrate an existing project:

```text
/claude-api migrate this project to claude-haiku-5-5
```

This one reports what would break and leaves the code as it is:

```text
/claude-api list what breaks moving to claude-haiku-5-5. Don’t edit code.
```

Both name the target model by its ID, `claude-haiku-5-5`.